A machine learning engineer is debugging a team of cooperating agents built with Claude Managed Agents on Amazon Bedrock. Looking at one execution thread of a session, she wants to know which agent setup it ran with and which other agents were on the team. She finds the first answer and searches the same object in vain for the second.

In the beta Managed Agents API on Amazon Bedrock, the `agent` field of a session thread is the resolved agent definition for that thread. It is a snapshot taken when the thread was created, so it shows the agent as it stood at that moment.

The multiagent roster is not repeated in this snapshot. She has to read it from the session's `agent`. The same holds for the thread object returned by Archive Session Thread.